**How Anthropic's prompt generator is built**

Anthropic's prompt generator, announced for the Anthropic Console on May 20, 2024, is based on a long prompt. That prompt contains numerous examples of task descriptions and prompt templates, which show Claude how to go from one to the other. It encourages Claude to plan the structure of the template before writing it. It also has a strong "spine" of XML tags that mark the beginning and end of each section for legibility. Anthropic made the full prompt viewable in a Colab notebook.